The `--fallback-model` flag sets Claude Code's fallback chain, the models to try when the primary fails, for one session. It takes a comma-separated list:

```bash
claude --fallback-model sonnet,haiku
```

The `fallbackModel` setting does the same job persistently, as an array in settings. When both are present, the flag takes precedence over the setting. Every entry can be a model name or an alias, and `"default"` expands to the default model.